**Anthropic API and HIPAA**

*Question:* Anthropic API, HIPAA, BAA. Available or not?

*Answer:* Available. For commercial products such as the Anthropic API and Claude for Work, Anthropic offers a HIPAA-ready configuration, and a BAA is available. The exact wording among Anthropic's compliance credentials is "HIPAA-ready configuration (BAA available)", so use that phrase when you record it.

That statement is made about the commercial products. Anthropic addresses its consumer products separately, meaning plans such as Claude Free, Pro and Max, along with Claude Code when it is used from an account on one of those plans. For more information on the HIPAA-ready configuration, go to Anthropic's Trust Portal.